**The `limits` array**

`limits` is the array of limiter values in each entry returned by the Claude API's `GET /v1/organizations/rate_limits`. Every object in it has two fields. `type` is a string naming the limiter type, for example `requests_per_minute` or `input_tokens_per_minute_cache_aware`. `value` is the number configured for that limiter type.

```json
"limits": [
  {
    "type": "type",
    "value": 0
  }
]
```